Last month a ticketing company changed the layout of its seat map, and only now does the designer, Oyelaran, wish she had marked the new buttons for tracking before launch. She assumes the chance to study how people used them has passed.

Contentsquare's listing in the Claude marketplace makes a claim that bears on her worry. It says that Contentsquare "automatically captures every user action and analyzes it retroactively, no tagging needed." Retroactive analysis means looking back at actions that have already been captured, and by the listing's account capture is automatic and requires no tags. If Contentsquare was already capturing actions on her site when the layout changed, the claim covers those untagged buttons. The listing also says she could ask Claude natural language questions about those analytics once the Contentsquare plugin is added.